A construction estimator's takeoff agent on `claude-opus-5-5` reads blueprint files through a string of tool calls. Logging the raw Messages API responses, the developer spots a thinking block with no text directly ahead of many `tool_use` blocks, while the screen, which renders only text blocks, shows nothing.

Such a block is where a progress update goes. A progress update is a short note for the person watching the agent, and it arrives as its own thinking block, placed right before the tool call that it introduces. The block is empty by default, which explains the silent interface.

To get the text, set `thinking.display` to `"updates"` and send the `thinking-display-updates-2026-08-18` beta on each request, because the setting is in beta. In the Python SDK:

```python
thinking={"type": "adaptive", "display": "updates"},
betas=["thinking-display-updates-2026-08-18"],
```

The app then has to render thinking blocks that contain text, in addition to text blocks.